**Schema review: why the `agents` table needs a version column**

The proposed table for our Claude Managed Agents integration stores only `agent_id`. The reviewer asks for a second column holding the agent's integer `version`.

**Where does the value come from?** Both `agents.create()` and `agents.update()` include `version` in their responses, so the row can be written right after either call. Existing rows can be backfilled from `.version` in the response of `GET /v1/agents/{id}`, which gives the current latest.

**What reads it?** Two code paths do. The field is optional in each, and it means something different in each.

The session launcher uses it to select a configuration (Python SDK):

```python
session = client.beta.sessions.create(
    agent={"type": "agent", "id": row.agent_id, "version": row.version},
    environment_id=environment_id,
)
```

That reference makes runs reproducible on a known-good version. With `agent="agent_abc123"`, or an object lacking `version`, the session takes whatever is latest at creation time.

The settings screen uses it as an optimistic concurrency check on `POST /v1/agents/{id}`. Including it is the recommended default, particularly for interactive callers like this screen. The value must be 1 or greater and must equal the agent's current version, or the API returns 409, regardless of whether the submitted fields already match what is stored. The handler then fetches the agent again and retries.

**Follow-up.** These two numbers can diverge. Sessions may stay pinned to version 3 while the agent is at 5, and an update carrying 3 would get a 409. The reviewer therefore suggests storing the pinned version in the table and having the settings screen read the current one when it loads.